When an AI agent working with the CE.SDK CreativeEngine needs to know exactly how an `engine.*` method is declared, which parameter types it takes or what type it returns, it needs a precise reference. The CoDesign plugin in the Claude marketplace includes one in the form of TypeScript signatures that its listing calls authoritative. This reference is the skill named api.